**Q: Google Cloud, Anthropic managed. What URL and auth for removing a workspace from a telemetry destination?**

Send the beta Remove a Telemetry Destination Workspace request to `claude.googleapis.com`, under your project's path, with an access token from `gcloud` as the bearer token:

```bash
curl https://claude.googleapis.com/v1/projects/$ANTHROPIC_GOOGLE_CLOUD_PROJECT/locations/global/claudeOrganization/invoke/v1/organizations/telemetry_destinations/$DESTINATION_ID/workspaces/$WORKSPACE_ID \
    -X DELETE \
    -H 'anthropic-version: 2026-10-21' \
    -H "Authorization: Bearer $(gcloud auth application-default print-access-token)"
```

After `claudeOrganization/invoke`, the URL continues with the same `/v1/organizations/telemetry_destinations/...` path that the Claude API uses. Fill in `ANTHROPIC_GOOGLE_CLOUD_PROJECT` with your project, `DESTINATION_ID` with the `tdst_...` destination and `WORKSPACE_ID` with the `wrkspc_...` workspace.

The call takes that one workspace off the destination's workspace list. Its spans stop going to the destination if the list is `include`, and they start if the list is `exclude`.